Is there a way to send a refused conversation to another Claude model without paying again to cache it? Claude Platform offers one at no extra fee. Without it, the retry would bill the previously cached tokens as cache writes on the new model. With it, the tokens that the refused request had read from cache are priced as cache reads instead. This free mechanism is fallback credit, currently in beta under the header `fallback-credit-2026-07-01`.